Gabriel starts a Claude Code background session on his Mac for a project folder, and it fails at start-up. On an older version he had little to go on and resorted to retrying from different directories.

Claude Code 2.1.333 (November 30, 2026) made these failures easier to diagnose. On macOS and Linux, `daemon.log` began showing the start of the error when a background session fails to start. In addition, when macOS refuses access to a folder, the refusal began pointing to Privacy & Security. On that version Gabriel opens `daemon.log` first and reads the beginning of the error. If it is a folder refusal, he follows the pointer to Privacy & Security. A teammate on Linux gets the log excerpt too, while the Privacy & Security pointer is specific to macOS.